In the events team's Slack channel, Hana wants Claude to summarize a planning document in Google Drive. The channel has no shared Drive access, but Hana linked Drive to her own claude.ai account months ago. She has been pasting the text in by hand.

Claude Tag, the Claude that teams on Team and Enterprise plans tag in Slack, can offer to use her connector (a tool on her own claude.ai account) for a task she asked for in a channel or group DM. It does so only after she allows it, and never for anyone else's request, so a teammate's follow-up task can't draw on her Drive link.

Beyond that exception, the boundary runs both ways. Hana's connectors don't do the channel's shared work, and the channel's connections, which are Claude Tag's own sign-ins, don't follow anyone into a DM.